`UpdatedAt`, `BadgeIssuedAt` and `ID` are the C# and Go SDK names for three fields of a Claude Academy enrollment, a member's course record from the Admin API: `updated_at`, `badge_issued_at` and `id`. Anthropic's Java SDK exposes them as `updatedAt()`, `badgeIssuedAt()` and `id()`. The PHP SDK names the two timestamps `updatedAt` and `badgeIssuedAt`. The enrollments endpoint is available to Claude Enterprise organizations, apart from those with HIPAA readiness enabled.